Every time a new school district signs up, an edtech vendor's engineer clicks through setup by hand to give it an isolated space on Claude Platform on AWS. She wants a provisioning script to create, rename, inspect and retire these spaces instead.

The spaces are workspaces, and five IAM actions in the `aws-external-anthropic` namespace cover their routes:

- `CreateWorkspace` authorizes `POST /v1/organizations/workspaces`.
- `ListWorkspaces` authorizes `GET /v1/organizations/workspaces`.
- `GetWorkspace` authorizes `GET /v1/organizations/workspaces/{id}`.
- `UpdateWorkspace` authorizes `POST /v1/organizations/workspaces/{id}`.
- `ArchiveWorkspace` authorizes `POST /v1/organizations/workspaces/{id}/archive`.

Updates use `POST` on the workspace's own path, and retiring one uses `POST` on its `/archive` path. `ListWorkspaces` is account-scoped, so the script's role needs it in a statement with `Resource: "*"` rather than one that names a workspace ARN.